**When one agent hands something to another in a Claude Managed Agents multiagent session, does that just come through as `agent.message`?**

No, cross-thread messages have their own pair of event types. `agent.message` is the agent's text output; traffic between threads is reported like this:

| Event | Field it carries | What the field identifies |
| --- | --- | --- |
| `agent.thread_message_sent` | `to_session_thread_id` | the thread the message is addressed to |
| `agent.thread_message_received` | `from_session_thread_id` | the thread the message came from |

The field always names the other party: the destination on a send, the origin on a receipt. Both events belong to multiagent sessions and sit in the `agent.*` namespace, unlike thread lifecycle events such as `session.thread_created`.